Take an hourly agent schedule on self-hosted Claude Managed Agents with all servers down from 1:50 to 4:20. The 2:00 and 3:00 runs never happen. The 4:00 run starts after recovery because it is the latest one missed and is under an hour late; had it been later than that, it would not start either. To see what a scheduled deployment lost this way, look in the server's log for `skipped a deployment's scheduled runs`.